**Regenerate Organization Webhook Endpoint Signing Secret (Claude beta API)**

Regenerate Organization Webhook Endpoint Signing Secret is a Claude beta API operation that replaces the signing secret of one organization webhook endpoint.

```
POST /v1/organizations/webhooks/{webhook_endpoint_id}/regenerate_signing_secret
```

Two conditions come with it. The previous secret stops working immediately, with no period in which both are valid. The replacement secret appears only in the response to this call, so that response is the one place a caller can read it.